A photo-printing startup signs one link per customer and reuses it for every picture going in or out of its bucket. Its backend engineer, Tomás, wants to do the same when Claude sends pictures through the company's connector.

Claude's file transfers for connectors, built on the experimental MCP extension `io.modelcontextprotocol/files`, call for narrower links. Each upload or download target (the object that says where Claude sends or gets one file) should have a URL that carries its own authorization, such as a short-lived signature, and its `credentials` field set to `"omit"`. Anyone holding the URL can use it until it expires. Tomás should therefore sign a separate URL for each file, valid either for that file's upload or for its download, not both. If he signs with temporary credentials, such as a cloud role's, they must last at least as long as the URL does.